**Q: Stopping rule for a Claude model × effort cost walk?**

Two conditions must hold together. First, no unprobed cell (a model tier at an effort level) projects to cost less than c*, the cost of the incumbent, which is your cheapest cell that passed the eval's quality floor. Second, the extension trigger is quiet. That trigger fires when the top row's low-effort cell failed and the row's passing cells price near the extension tier above the grid; in that case you probe the extension tier's low-effort cell first.

When both conditions are met, the incumbent is the answer. Untested cells can remain, as long as none of them projects under c*.